**Planning to print the reason for each permission decision in our chat UI. Which field holds it? It's missing on calls that went through.**

The field is `reason_code`, but keep it out of the UI. In Claude Managed Agents (beta), a `reason_code` such as `high_risk` or `indeterminate` is a value for your client to branch on and store in audit records, and it isn't text for end users.

Its absence on successful calls is expected. The code shows up under the `auto` permission policy when the outcome is `ask` or `deny`. A call that `auto` allowed has only this `evaluation` on its tool-use event:

```json
{"type": "auto", "evaluated_permission": {"type": "allow"}}
```

Make your client tolerate a `reason_code` it doesn't recognize.